**A conversation about the word "succeeded"**

Two developers were reading output from the Message Batches API, the Claude API feature for asynchronous bulk Messages requests.

"My batch has ended," the newer one said. "Can I keep the `succeeded` results and drop the rest?"

"Know what the rest are first," her colleague replied. "An ended batch gives every request one of four result types, namely `succeeded`, `errored`, `canceled` or `expired`. You pay nothing for the `errored`, `canceled` and `expired` ones."

"So `succeeded` means that I can load it into the database?"

"It means that the request was successful and the message is included. Are you using structured outputs, where the response is supposed to follow your schema?"

She was.

"Then read the stop reason before you use the result. In rare cases a `succeeded` result doesn't match the schema. On models later than Claude 5.5, a stop reason can tell you when that has occurred."

"Is that the only catch?"

"There is a second one if your requests use Resumable Messages. With that feature, a result marked `succeeded` might be a paused turn, one that hasn't finished yet. Your code has to check for the pause and resume the turn."

"I was going to process results the next morning."

"For paused turns that is risky. Resuming depends on a resumption token, and the token can expire soon after the batch ends. Resume those turns promptly."